**Rules known in advance versus step-by-step investigation**

Two kinds of tool work look similar in an AI agent built on Claude. In one, the way to filter results is known ahead of time, as in "keep the 3 services that fail most." In the other, each result shapes the next step, as when one log points Claude to the following log to search. Code written before any tool has run can handle the first kind, while the second depends on Claude reading every result. That makes the first a good match, and the second a weaker one, for programmatic tool calling.